An agent with its tools disabled can still answer another agent in Claude Managed Agents, because messaging between agents is handled by the platform and is not itself a tool. The road trip planner quickstart in anthropics/claude-quickstarts relies on this. Its reviewing agent, on `claude-opus-5`, evaluates only the text of the draft, which keeps the step quick and leaves a poisoned draft with nothing to invoke. The setting is `type: agent_toolset_20260401` with `enabled: false` under `default_config`, declared for the Plan reviewer in `agents/plan-reviewer.md`.